The graphing skill of Anthropic's claude-tag-data-viz plugin gives a pattern for static PNG or SVG charts, using matplotlib and the skill's helper kit chartkit, imported as `ck`:

```python
c = ck.theme()
fig, ax = plt.subplots(figsize=(10, 5))
# ...plain matplotlib against the data, using c.accent, c.secondary, ck.palette(...)
ck.finish(ax, title="What the chart shows", subtitle="scope or time range",
          source="source: where the data came from, date")
print(ck.save(fig, "out/report", formats=("png", "svg")))
```

The theme comes first and supplies the colors, the plotting in the middle is plain matplotlib, and the last two calls add the title frame and write the files.